An employee who is signed in and wants to see their own pay from UKG inside Claude has several views available: the most recent statement, the last N statements, totals, or pay across a month, a quarter, a year or a chosen date range. Explanations of earnings, deductions, taxes and taxable wages are available as well. In the UKG Anywhere plugin for Claude, the skill responsible for all of this is `employee-pay-statement-skill`.